Claude Opus 5.6 is a Covered Model, so on Claude Models on Google Cloud (Anthropic managed) it requires 30-day data retention unless your organization qualifies to use it under zero data retention (ZDR). The same rule governs the other Covered Models. Whether you qualify is a question for your Anthropic account representative. If the answer is no, run ZDR workloads on a model that lacks this requirement, or look at the other ways to use a Covered Model.